A product engineer at a small logistics firm wants a chat window where staff can drop in a CSV and ask questions about it, and she would rather not design tables to store conversations. The assistant-ui × Claude Managed Agents quickstart, found at `managed-agents/assistant-ui` in the GitHub repository anthropics/claude-quickstarts, fits that wish. It is a Next.js chat app. The assistant-ui library renders everything on screen, and each conversation gets one Managed Agents session, which runs a spreadsheet analyst agent and holds the transcript.

The app has no database. The sidebar is simply the list of sessions, so a conversation in the sidebar corresponds to one session. She can start from this app without writing a storage layer for chats.